A Terraform configuration can read several kinds of detail about an existing Claude Managed Agents agent. Its `id`, `name`, `description`, `system` and string map `metadata` are available, along with its `model`, `tools`, `skills`, `mcp_servers`, `multiagent` and `execution_identity`. History comes from `version`, `archived_at`, and the RFC 3339 timestamps `created_at` and `updated_at`. All of these are read-only, and they appear on each entry of `items` in the `anthropic_beta_agents` data source of the Anthropic provider (public beta).

```hcl
data "anthropic_beta_agents" "agents" {}

output "first_updated_at" {
  value = data.anthropic_beta_agents.agents.items[0].updated_at
}
```